Long agentic tasks go more smoothly when the model can pace its own token use. Claude Platform supports this by letting a developer state an advisory allowance for the full loop, covering what the model thinks, the tool calls it makes, the tool results it reads and the output it writes. Supported models, claude-fable-5-2 and claude-haiku-5-5 among them, self-regulate against that number. The feature is called task budgets, and it is a beta that needs the `task-budgets-2026-03-13` header.